**Which lesson of "Claude Code in action" matches your question?**

"Claude Code in action" is a Claude Academy course about Claude Code. If you arrive with a specific topic in mind, the lesson titles point you to the right part of it.

*Your topic is setting up Claude Code.* Go to the section "Configure Claude". It holds four lessons, and the choice among them depends on what you want to set up. For the CLAUDE.md file, take "A CLAUDE.md that follows". For permission modes, take "Permission modes", and for hooks, take "Hooks". The remaining lesson in that section is "Verification skills".

*Your topic is work that you repeat.* The section "Automate repeat work" has two lessons. Choose "Scheduled tasks and headless" if scheduling or headless use is what you are after, and "GitHub Actions and Code Review" if your interest is in either of those two.

*Your topic is checking results or sharing.* Open "Verify and share", which also has two lessons. "Trust it: Verifying unsupervised runs" is the one for runs that happened without supervision, and "Plugins" is the one on plugins.

Verification appears in two lesson titles, in two different sections. "Verification skills" belongs to "Configure Claude", while "Trust it: Verifying unsupervised runs" belongs to "Verify and share".